**Should I send both failure flags to be safe?**

*Belt-and-braces type here. For a failed async tool call in the Claude Messages API, I planned to send `status: "failed"` together with `is_error: true`. Any downside?*

The request fails. One `tool_result` block can't carry both fields, and the API answers with a 400 `invalid_request_error`, `` `status` and `is_error` cannot be sent together ``, before it calls Claude. The value of `is_error` makes no difference, because `is_error: false` counts as having the field too. Report the failure through `status` alone:

```json
{
  "type": "tool_result",
  "tool_use_id": "<id of the tool_use block>",
  "status": "failed",
  "content": [{"type": "text", "text": "Backup aborted: disk full."}]
}
```